# Decision guide: plugin, routine, or cloud scheduled task

Three features come up when a team wants Claude to handle repeated work. Two belong to Claude Tag, the second generation of the Claude app in Slack, and one belongs to Claude Code.

**The need is for Claude in Slack to know how to do something.** Use a Claude Tag plugin. A plugin packages skills that show Claude how to work with a particular tool or carry out a particular process. Anthropic supplies plugins for common tools, and an organization can add plugins of its own.

**The need is for Claude in Slack to do something on its own.** Use a Claude Tag routine, a task that Claude runs by itself either on a schedule or a single time. A daily digest and a channel watch are both examples. Any person in the channel can ask Claude to create a routine, to list what is scheduled, or to disable one. Check the channel's access before choosing this option, because a routine runs with what the channel can reach and does not take on its creator's access.

**The need is for a task that runs under one person's account in Claude Code.** Use cloud scheduled tasks. This Claude Code feature was formerly named routines, which makes it easy to confuse with the Claude Tag feature, but the two are separate.

| | Claude Tag routine | Claude Code cloud scheduled task |
| :- | :- | :- |
| Product | Claude Tag | Claude Code |
| Runs under | The agent identity | An individual user's account |

The agent identity is the set of service accounts Claude acts with: the Claude app in Slack, the Claude GitHub App on code, and the credentials an admin provisions for every other tool.